**Q: Our identity provider moved to a new URL. If I change the URL on our Claude API federation issuer, does that only affect token matching?**

It can affect more than matching. Setting `issuer_url` in an Update Federation Issuer request (`POST /v1/organizations/federation_issuers/{federation_issuer_id}`) replaces the value that a token's `iss` claim is matched against, and that match must be exact. For a discovery-mode issuer with no `discovery_base`, the same URL is also where Anthropic fetches the OIDC discovery document and signing keys. Changing `issuer_url` on such an issuer therefore repoints its JWKS source too, so confirm that the new URL serves both. A change to a well-known shared platform is rejected while any live rule under the issuer would not constrain tenant identity.